An engineering manager at a market-research firm wants to know how much of the Claude API bill goes to web searches rather than tokens. In the export his team keeps, the columns that should say what each charge was for are blank.

That export comes from the legacy Get Cost Report endpoint, `GET /v1/organizations/cost_report`. Two fields label a cost item, `description` and `cost_type`, and both are `null` unless the request groups by description. Adding that grouping fills them:

```bash
curl -G https://api.anthropic.com/v1/organizations/cost_report \
    -H 'anthropic-version: 2026-10-21' \
    -H "Authorization: Bearer $ANTHROPIC_API_KEY" \
    -d 'starting_at=2025-08-01T00:00:00Z' \
    -d 'group_by[]=description'
```

`cost_type` takes one of four values: `"code_execution"`, `"session_usage"`, `"tokens"` or `"web_search"`. He can total the items marked `"web_search"` and compare them with those marked `"tokens"`. New integrations should use `GET /v1/organizations/analytics/cost`.